# How to swap the earlier Claude for M365 store back in on Windows

After the September and October 2026 Microsoft 365 updates for Windows (Version 2608 and 2609), Office can open the Claude for M365 add-in on a new, empty storage folder, so earlier chats and uploaded skills disappear from view. An IT administrator can put the earlier store (the add-in's IndexedDB databases) back. This procedure assumes you have already backed up the stores, identified the earlier one as a `.leveldb` and `.blob` pair, and found the `Default\IndexedDB` folder that Office uses now.

1. Close every Office app.
2. Look through that `Default\IndexedDB` folder for any name ending in `.bak`. Such a name means folders from a previous swap remain. Stop there, and rename or copy nothing.
3. Add `.bak` to each of these folders that exists:

```
https_pivot.claude.ai_0.indexeddb.leveldb
https_pivot.claude.ai_0.indexeddb.blob
https_pivot.claude.ai_0
```

4. Confirm that every rename succeeded. If one failed, strip `.bak` from the folders you just renamed and stop.
5. Copy the earlier store's `.leveldb` and `.blob` folders in, keeping their original names.
6. Open the Office app and the Claude pane.

Do not skip the third name in step 3. That folder is a store in the newer format, and the WebView2 runtime can delete it the next time the Claude pane opens if the earlier folders sit beside it.

The earlier skills and chats now appear, although some chats can stay unlisted in a third-party platform deployment. Office can change the folder again after a later update, so ask the user to act immediately: download the transcripts they need and, where the **Skills** menu offers **Save to claude.ai**, save every uploaded skill there.